Every week, an IT administrator at a design agency posts a reminder asking developers to pick the company's own environment when they start a Claude Code cloud session, and every week someone picks an Anthropic-hosted one by habit. The agency uses Claude Code self-hosted environments, in public beta on Team and Enterprise plans, which run sessions on runners inside its network.

A setting can replace the reminder. An Owner can hide Anthropic-hosted environments from the **Cloud environments** page at claude.ai/admin-settings/cloud-environments, which leaves self-hosted environments as the only option in the environment picker. The change applies to the whole organization, and it takes the Owner role, so she has to ask an Owner if she isn't one herself.